**`ApiError` and `httpErrorMessage`**

`httpErrorMessage` is the function in the complete example of the mcp-builder skill's Node/TypeScript v2 guide that produces error messages saying how to recover. The guide advises mapping upstream HTTP statuses and timeouts to such messages, for instance "Rate limit exceeded. Wait a minute before making more requests." `ApiError`, which the API helper throws when `!response.ok`, takes its message from `httpErrorMessage`. It also keeps the HTTP status, so that a caller can treat a 404 differently from a 401 or a 429.

```typescript
if (!response.ok) throw new ApiError(response.status);
```